A museum's audio-guide team had Claude draft exhibit scripts in one bulk submission from Ruby. The developer now needs a plain string per exhibit to save, but what comes back for each reply is a list of pieces.

Those pieces are content blocks. In the Claude API Ruby SDK, a succeeded Message Batch result holds its reply in `result.message`, and `result.message.content` lists blocks that each have a `type`. Keeping the `:text` blocks and joining them yields the string:

```ruby
client.messages.batches.results_streaming(batch.id).each do |entry|
  result = entry.result
  next unless result.type == :succeeded
  text = result.message.content.filter_map { |block| block.text if block.type == :text }.join
  puts "[#{entry.custom_id}] #{result.message.stop_reason}: #{text}"
end
```

`filter_map` drops blocks of other types, and `:text` is written as a Symbol. Printing `stop_reason` matters too, since `:succeeded` includes refused and cut-off replies.